**`title` and the approval prompt for app tools**

The `title` of an app tool is what a user sees, together with the connector, when Claude asks for approval to run a tool in an MCP App's view. Without a `title`, the prompt shows the tool's `name`. The user can also read the values that Claude is sending, the `description`, and the tool's inputs. This definition appears as "Add item"; with `title` omitted it would appear as "add_item":

```ts
{
  name: "add_item",
  title: "Add item",
  description: "Add an item to the shopping list that is open in this view.",
  inputSchema: {
    type: "object",
    properties: { name: { type: "string", description: "The item to add" } },
    required: ["name"]
  }
}
```